`sandbox.excludedCommands` is a Claude Code setting that holds an array of command patterns. It names commands to run outside the Bash sandbox, such as tools that don't work under it. The key is unset by default, so no command is excluded.

```json
{
  "sandbox": {
    "excludedCommands": ["docker compose *"]
  }
}
```

The list isn't a security boundary. An excluded command still goes through the regular permission flow, but it can run unsandboxed with the same access to files, credentials, and hosts that you have.